A clinic administrator wants staff to be able to work with patient records through Claude and asks what has to happen first. For Claude Enterprise, Anthropic offers a HIPAA-ready configuration, available with a BAA (Business Associate Agreement) from Anthropic. The order matters: once the configuration is enabled, the organization can process Protected Health Information (PHI) through Claude in accordance with HIPAA. The administrator's path therefore has two parts, which are obtaining the BAA from Anthropic and having the HIPAA-ready configuration enabled for the clinic's Claude Enterprise organization. Staff use of Claude with PHI follows that step. Claude Enterprise is the plan that gives employees access to Chat, Claude Cowork, Claude Code, and company connectors under admin controls.